**`/steward` as the restart command for a watch**

`/steward` starts a Claude Code watch again after it has ended. A watch is Claude's ongoing work on your pull request: failing checks, merge conflicts and reviewers' comments. The command skips the review that `/ship` performs. When you restart, include any base branch or bot that you named before. For example, a watch that included a review bot named `my-lint-bot` is restarted like this:

```text
/steward +my-lint-bot
```